**If I put my own string in `match.audience` on the Anthropic federation rule and set the same string in Okta, they agree, so that works, right?**

Agreement between those two settings is not the whole check. For Okta tokens used in Claude API Workload Identity Federation, Anthropic validates the `aud` claim against a fixed value, `https://api.anthropic.com`. Set the audience of your Okta custom authorization server to exactly that URL, so the access tokens it issues carry it in `aud`.

Anthropic's example federation rule for Okta repeats the same URL in its `match` block, next to the service app's Client ID:

```json
{
  "match": {
    "subject_prefix": "0oa1b2c3d4e5f6g7h8i9",
    "audience": "https://api.anthropic.com"
  }
}
```